**Q: The inputs are typed, so the SDK validates them before my driver sees them, right?**

Barely. For the beta browser toolset (`browser_toolset_20260801`), the Anthropic TypeScript SDK performs just two checks on what the model sent: `navigate`'s `url` must be a string, and `file_upload`'s `paths` and `document_ids` must be lists of strings. Nothing else is verified, even though `input` is typed as `BetaBrowser<Member>Input`.

Validation of the rest belongs in your driver. Throw `ToolError` when a field is missing or malformed. Throw it too when a `wait` or `hold_key` call asks for a `duration` longer than your driver supports. The model reads the error's text and the run continues.